Claude Platform on AWS became an inference provider for third-party (3P) deployments of Claude Desktop in v19.9903.0 (2026-12-10). An administrator selects it by setting `inferenceProvider` to `anthropicAws`. Two more keys go with that value: `inferenceAnthropicAwsRegion` and `inferenceAnthropicAwsWorkspaceId`, which carry the region and the workspace ID.